**Fetching only what changed since the last sync**

Every night Olu's data pipeline downloads his company's entire Claude Academy course history to find a handful of changes.

The List Academy Enrollments endpoint of the Claude API can narrow by update time. The query parameters `updated_at[gt]`, `updated_at[gte]`, `updated_at[lt]` and `updated_at[lte]` each take an RFC 3339 timestamp, and they can be combined into a window. The request must also set `order_by=updated_at`:

```
GET /v1/organizations/academy/enrollments?order_by=updated_at&updated_at[gte]=2026-12-07T00:00:00Z&updated_at[lt]=2026-12-08T00:00:00Z
```

The lower bounds are not exact. Both `[gte]` and `[gt]` also return enrollments updated slightly before the timestamp, so Olu may receive records that he already has, and he merges them by `id`. Enrollments can also leave the list without notice.

The endpoint works for Claude Enterprise organizations only, excluding those with HIPAA readiness enabled, and not for Claude Platform (Claude Console) organizations.